**Token counting in Rust: do I rebuild the whole prompt in a second struct?**

No rebuilding is needed. The Anthropic Rust SDK (the `anthropic` crate, in beta) can derive the counting request from the message params you already have. `MessageCountTokensParams::from(&params)` converts a reference to your `MessageCreateParams`, and `count_tokens` on the messages client sends it to the Claude API:

```rust
let params = MessageCreateParams::new(
    "claude-opus-5-6",
    [MessageParam::user("Review this long report.")],
    16000,
);
let count = client
    .messages()
    .count_tokens(MessageCountTokensParams::from(&params))
    .await?;
```

The conversion only borrows `params`, so the same value remains available for `client.messages().create(&params)` afterwards.